Limiting a Glean search to particular source apps depends on how many apps are wanted. For a single app such as Slack, the request passes its name as a plain string:

```json
"requestOptions": {
  "facetBucketSize": 10,
  "datasourceFilter": "slack"
}
```

For more than one app, such as Confluence and Google Drive together, it passes an array like `["confluence", "gdrive"]`. In the Glean Client REST API reference used by the enterprise-search skill (anthropics/claude-tag-plugins), the string option is `requestOptions.datasourceFilter` and the array option is `requestOptions.datasourcesFilter`.